**My parser splits every Claude Managed Agents event type on the dot, since they're all `{domain}.{action}`. It just choked on `event_start`. What is that?**

It's an event delta, the exception to that rule. Persisted event types in Claude Managed Agents (beta) follow `{domain}.{action}`, but the stream-only previews you receive after opting in with `event_deltas` don't. There are two types.

`event_start` announces that a previewed event has begun generating, and it carries that upcoming event's `type` and `id` (`Type` and `ID` in C# and Go). `event_delta` delivers incremental content, with `event_id` identifying the previewed event it belongs to. That field is `eventId` in Java, `eventID` in PHP and `EventID` in C# and Go. Neither type is ever persisted.